The `agents/` directory is where a Claude Code plugin keeps its agents, according to the plugin-dev agent-development skill. Each agent is a Markdown file, and all `.md` files in `agents/` are auto-discovered. The skill's sample layout shows a plugin with three agents:

```
plugin-name/
└── agents/
    ├── analyzer.md
    ├── reviewer.md
    └── generator.md
```